**Q: I assume that if I ask Claude to prep me for a deal, it just dumps a list of CRM records into the chat. Is that all I'd get?**

No, it does analysis too. Claude searches your connected CRM for deals comparable to yours, then looks for patterns that separate the wins from the losses. It puts the key insights and data points into a deal preparation artifact, a briefing document you can scan before your call. As an illustration, for a mid-market healthcare deal Claude might report finding 9 comparable deals from the last 18 months, 6 won and 3 lost, and build the artifact around what distinguished the two groups.